A sample of 25–60 items, set by risk and volume, is recommended for per-transaction SOX controls, whose population varies. Less frequent controls need fewer: 20–40 out of roughly 250 for daily, 5–15 out of 52 for weekly and 2–4 out of 12 for monthly, each range depending on risk. Quarterly controls take 2 of 4, and for an annual control the single instance is tested. These figures come from the sample size table in sox-testing, a skill in Anthropic's Finance & Accounting plugin.